A newly promoted head of compliance at a mid-sized asset manager has been asked by the chief operating officer where an AI model could take routine work off her team. She needs a concrete list to bring to the meeting.

Anthropic's guide "The AI investment firm" gives one for the middle office. It says compliance teams at investment firms work with Claude on five kinds of task: preparing alert queues, reviewing transcripts of expert calls, answering policy questions, running a first pass on marketing materials, and tracking regulatory change. Where the guide describes alerts and transcripts, a compliance officer makes the call or reviews what Claude flags, and its check of marketing materials is called a first pass. The guide covers legal counsel's uses of Claude alongside these compliance tasks.